# Self-test: predict what this computer use loop does

The Python excerpt below is the body of `sampling_loop(model, messages, max_iterations=10)`, a simplified agent loop for Claude's computer use tool. `client` is `anthropic.Anthropic()`, `TOOLS` declares only `{"type": "computer_toolset_20260801"}`, and the model is `claude-opus-5-6`. The helper `process_tool_calls` runs computer use member calls, such as `type`, in order and answers nothing else.

```python
for _ in range(max_iterations):
    response = client.messages.create(
        model=model, max_tokens=4096, messages=messages, tools=TOOLS
    )
    messages.append({"role": "assistant", "content": response.content})
    tool_results = process_tool_calls(response)
    if not tool_results:
        return messages
    messages.append({"role": "user", "content": tool_results})
return messages
```

**1. Claude returns three calls in one response. How many `user` messages are appended?**
One. Several calls in a response form a batch action, and every result goes into a single message.

**2. Which call is probably last in that batch?**
`screenshot`. `claude-opus-5-6` typically ends a batch that way to see the outcome before it decides what comes next.

**3. The batch ends with `type` instead. What can the application do?**
It can attach a screenshot as an additional `image` block on the final `tool_result`. Claude gets the current screen, and the round trip spent waiting for Claude to ask is saved. Prompting Claude to finish every batch with a screenshot is the alternative.

**4. A teammate adds `{"type": "bash_20250124", "name": "bash"}` to `TOOLS` and changes nothing else. Claude replies with only a bash call. What happens?**
The helper ignores it, `tool_results` is empty, and the loop returns as though the task were complete. The fix is to dispatch bash `tool_use` blocks in the same pass, and the same applies to the text editor tool.